Whenever a translator opens a job in a subtitling app, the backend prepends the same page of rules about line length, reading speed and speaker labels. The developer wonders whether that text has a better home.

In Claude Managed Agents, it fits a skill. A prompt is a conversation-level instruction for a one-off task. A skill is a reusable, filesystem-based resource that loads on demand, so the same guidance need not be supplied in conversation after conversation. The test is repetition: "keep this character's nickname untranslated in episode four" stays a prompt, while the house subtitling rules become a skill.

The developer creates a custom skill through the Skills API, then lists it in the `skills` array when creating the agent:

```json
{ "type": "custom", "skill_id": "skill_abc123" }
```

The agent uses the skill automatically when it is relevant, and the backend stops prepending the page.